**Q: What stops an MCP sampling exchange with tools from going around forever?**

Iteration limits are the recommended safeguard, and both sides are expected to supply them. In Model Context Protocol version `2026-07-28`, the client and the server SHOULD each implement iteration limits for tool loops when tools are used in Sampling.

A tool loop arises when a server includes a `tools` array in its sampling request to a client that declared the `sampling.tools` capability. The model stops with `stopReason: "toolUse"`, the server returns tool results, and the conversation continues, possibly with further tool calls. An iteration limit caps the number of those rounds.

Sampling is deprecated as of `2026-07-28`: new implementations SHOULD NOT adopt it, and existing ones SHOULD migrate to integrating directly with LLM provider APIs.